Claude Tag Bundles, the named sets of access that Claude can use in a Slack channel or Slack workspace, have two places where they are managed. Creating a Bundle and editing it work both in claude.ai and through the API. Two operations are limited to claude.ai: changing the Bundle's connectors and deleting the Bundle. The Anthropic Terraform provider states these limits in its documentation for the `anthropic_beta_claude_tag_bundle` data source.